**The `<thought_process>` and `<sql>` output instructions**

`<thought_process>` and `<sql>` are the two XML tags that Claude is told to use in the chain-of-thought prompt of the Claude Cookbook guide "Text to SQL with Claude" (September 23, 2024). Chain-of-thought means working through a problem in steps before answering. The instructions are the last two lines of the prompt, and they ask for the reasoning first and the query second. Because the query sits in its own tagged block, the guide's Python code can parse it separately from the explanation.

```text
Within <thought_process> tags, explain your thought process for creating the SQL query.
Then, within <sql> tags, provide your output SQL query.
```